**Jailbreak and harmful-content reports**

Someone who encounters a jailbreak or harmful content from a Claude model can send it to Anthropic's responsible disclosure channel, which routes reports of that kind as well as plugin vulnerabilities. These issues concern how Claude models behave, so they are not treated as vulnerabilities in a plugin's code. That is the position of the Claude Security plugin's security policy, which lists them as out of scope for the Claude Code plugin.